Three parts make up the layout: controls that the user can interact with on one side, a preview that updates live on the opposite side, and a prompt output along the bottom with a button for copying it. When all three are packed into one self-contained HTML file, the result is what the Playground plugin in Anthropic's claude-plugins-official repository calls a playground.